**Two ways to unassign teams from a Zoom Contact Center queue**

Removing several teams from a queue in one call means sending DELETE to `/contact_center/queues/{queueId}/teams`; the Zoom Contact Center API names this `batchDeleteQueueTeams`. Removing only one team means sending DELETE to `/contact_center/queues/{queueId}/teams/{teamId}`, named `deleteQueueTeam`. Teams are placed on the queue in the first place by a POST to `/contact_center/queues/{queueId}/teams`, and that operation's ID is `assignQueueTeams`.